A workspace can exist even though the request that created it came back with an error code. This happens in one case when you create a workspace through the Claude Admin API with a customer-owned Amazon S3 bucket already attached, a feature of Enterprise Frontier Safeguards (beta). A script that repeats every failed Create Workspace call would do the wrong thing here, since the request must not be sent again. The code that identifies this outcome is `workspace_created_incomplete`.